A wine pairing service drops an unreliable tasting-notes site partway through a session and adds a better one. The developer wants to know when the working threads notice, and whether the vintage specialist's list is rewritten too.

In a Claude Managed Agents multiagent session (beta, header `managed-agents-2026-04-01`), the `web_search` and `web_fetch` lists change by updating the tools of an idle session. Every thread applies the new lists from its next turn. The update leaves alone the own lists of any agent in the `predefined_agents` list of `subagents`; those remain as the agent's definition set them at session creation.

For the specialist, the dropped site becomes unreachable on its next turn, because the session agent's current lists bind it. The added site is reachable only if the specialist's own `allowed_domains`, when it has them, also cover that host.